**Stopping a user-added server's widget from calling a tool**

To keep the interactive widget (MCP App) of a user-added local MCP server away from a tool, an administrator of Claude Desktop on 3P blocks the tool in the organization's settings. The app then turns down the widget's call. A user's own **Blocked** choice is not enough in Code sessions on the device or in WSL from version 19.28495.1. One way to set the organization-level block is to write the tool as `mcp__<server>__<tool>`, with double underscores between the parts, and add that name to `disabledBuiltinTools`.